To be forgiving, Olu made his customer-support agent accept every instruction folder it found. Its list of capabilities now shows one entry with a blank summary, and a file with a garbled header crashes startup.

His agent loads Agent Skills, and forgiving behavior has limits. Lenient validation means that a client warns about issues in a `SKILL.md` file and still loads the skill when possible, but two cases call for skipping the skill and logging the error.

The first is a `description` that is missing or empty. A description is essential for disclosure, the step where the model is shown each skill's name and description so that it knows what is available. The second is YAML frontmatter that is completely unparseable.

Olu skips and logs both cases. Name problems, such as exceeding 64 characters or not matching the parent directory, still get only a warning.